**The JupiterOne connector for Claude**

JupiterOne is described in its Claude marketplace listing as an agentic risk management platform. It maps an organization's cloud resources, identities, devices and vulnerabilities, together with the relationships between them, into a queryable graph. The graph therefore holds two kinds of information: the assets themselves and the links that connect one asset to another.

The JupiterOne connector brings that graph into Claude. A user can ask questions about their JupiterOne agentic security and IT asset graph in natural language, and can manage alerts, rules and dashboards in the same way.

Six activities make up the connector's stated scope:

1. Running J1QL queries against the asset inventory. J1QL is the name of the queries used to search that inventory.
2. Exploring entity types.
3. Triaging active alerts.
4. Creating and evaluating detection rules.
5. Reviewing integration ingestion status.
6. Building dashboards.

Some of these activities examine what JupiterOne already holds, such as exploring entity types or reviewing ingestion status. Others produce something new, such as a detection rule or a dashboard. The connector thus covers both looking things up and making changes, and natural language is the way a user asks for either kind of work on the graph.